Tokens already in circulation can outlast the action that stops an agent: each can stay usable for 5 more minutes unless the MCP server introspects it every time. This holds for a Keycloak realm that accepts workload authorization grants from a self-hosted Claude Managed Agents deployment, where every agent and subagent has its own user. The action itself is disabling each user that the deployment's operator names.